**Advisor, server tools, MCP connector and programmatic tool calling in async requests**

The advisor tool is supported in Claude Messages API requests that use async tools, on one condition. When the request has the wait tool, a running result or a late result, the advisor's `model` must support async tools, or the API returns a 400 error. Server tools, the MCP connector and programmatic tool calling can also appear in such requests, but with limits: calls made through them can't be async.